**Five misconceptions about Claude token counts**

*"A tokenizer is a tokenizer, so `tiktoken` will do."* `tiktoken` is OpenAI's tokenizer. On typical text, its figure falls about 15-20% short of the number of tokens that Claude uses, so it should not be used to size Claude prompts.

*"The error is steady, so adding 20% fixes it."* The 15-20% range describes typical text only. When the input is source code or is written in a language other than English, `tiktoken` undercounts by much more, and a correction tuned to ordinary prose still leaves the number too low.

*"Switching to `gpt-tokenizer` solves the problem."* It does not. Estimates from `tiktoken`, `gpt-tokenizer` and similar tools are all wrong for Claude. Accurate numbers come from the Claude API's token counting endpoint, `POST /v1/messages/count_tokens`.

*"Any Claude model ID gives the right number."* Counts are specific to the model. If inference will run on `claude-opus-5-6`, the counting request names `claude-opus-5-6` as well:

```python
from anthropic import Anthropic

client = Anthropic()
resp = client.messages.count_tokens(
    model="claude-opus-5-6",
    messages=[{"role": "user", "content": "Summarize this quarter's results."}],
)
print(resp.input_tokens)
```

This example uses the Anthropic Python SDK, where the endpoint is reached through `client.messages.count_tokens`.

*"The endpoint can compare this request with my last one."* `count_tokens` is stateless, meaning that it keeps nothing from one call to the next. Measuring how a file changed between two versions therefore takes one call for the old text and another for the new text. The developer's own code then subtracts one count from the other.